Mandatory deny paths in Anthropic Sandbox Runtime (srt), the locations always blocked from writes, are protected even before they exist. On Linux, bubblewrap either covers the missing path with a read-only `/dev/null` or mounts an empty read-only directory at the first intermediate component that is missing. The mount points this leaves on the host are removed by `cleanupAfterCommand()`. On macOS the rules are glob patterns, which match existing and new files alike.